Printing Claude's reasoning summary and answer under their own labels as they arrive takes a Python program with three parts: a request for summarized thinking, a label whenever a block starts, and printing of each delta with `end=""` and `flush=True`. The Anthropic SDK method that supplies the events is `client.messages.stream`, shown here with `claude-opus-5-6`.

```python
client = anthropic.Anthropic()
prompt = "Which should apply first, a 25% discount or a $15 coupon?"

with client.messages.stream(
    model="claude-opus-5-6",
    max_tokens=16000,
    thinking={"type": "adaptive", "display": "summarized"},
    messages=[{"role": "user", "content": prompt}],
) as stream:
    for event in stream:
        if event.type == "content_block_start":
            print(f"\n[{event.content_block.type}]")
        elif event.type == "content_block_delta":
            if event.delta.type == "thinking_delta":
                print(event.delta.thinking, end="", flush=True)
            elif event.delta.type == "text_delta":
                print(event.delta.text, end="", flush=True)
```